# Briefing: what the pull request review crew trusts in CI

**Subject.** The pull request review crew, `pr-review-crew/` in the GitHub repository anthropics/claude-quickstarts, running through `review.yml`.

**Where pull request code runs.** Its crew job has the model key and a token that can only read, and it runs the pull request's code inside the sandbox alone. The job covers ready pull requests from branches of the same repository. Forks, Dependabot's pull requests and the crew's own stacked pull requests (`review-crew/pr-N` into another branch) get no review.

**The mark.** A check run called `review-crew / mark`, placed on the head it describes, records the last head reviewed to the end and the number of people who must approve. Later pushes are reviewed for what changed since that head. The whole pull request is reviewed after a force push, after a merge into the branch, or when no mark exists. The classifier reads all of it every time.

**The saved report.** Every run stores the artifact `crew-report` for 30 days, and the mark names that run. Because the job that wrote the report ran the pull request's code, the next run treats it as untrusted. It checks each file's size and each finding's name, path and patch, and runs the earlier tests only in the sandbox. The report can add findings and can never lower the approval count. With no earlier report, on a first run or after 30 days, the review covers the whole pull request.

**A known gap.** A later push never lowers how many people must approve, so it cannot undo a count that an earlier review asked for. A force push starts the count again. An author who force-pushes can have the changes reviewed afresh until a run comes back clean, and the crew's CI README says the hard gate (`gate.yml`) does not close that either.